Manual template selection or autofill: which one a campaign uses in Anthropic's small-business plugin depends on the owner's Canva tier. Autofill from brand templates is described as available on Canva Enterprise. Pro and Teams are described as lacking an autofill API, which leaves templates to be chosen by hand from the user's library. These tier statements come from the canva-creator skill, which lists the Canva tier among the items to confirm before Stage 1.